The IT administrator of a nonprofit writes a script to change which GitHub repositories Claude can work in. It succeeds for one team's setup and comes back with a 400 for another.

The script calls Update Bundle Repositories, one of the Claude API's beta organization endpoints for Claude Tag:

```
POST /v1/organizations/claude_tag/bundles/{bundle_id}/repositories
```

This endpoint replaces the GitHub repositories that a Bundle grants Claude write access or read-only access to, for the Bundle named by `{bundle_id}`. Not every Bundle accepts it. Some Bundles are managed in claude.ai, and an update of one of those returns 400. When the administrator sees that status, one thing to check is whether the Bundle in question is managed in claude.ai.